How an app reaches Claude determines which refusal-retry method fits. If the API can do the retry for the app's model and platform, a single request suffices, so server-side fallback comes first. If it can't and the app uses an SDK, middleware on the client can send the second request, which is client-side fallback (beta). An app making raw HTTP calls, or one with its own rules for retrying, writes the retry itself and uses fallback credit.